DNS authentication is one of the ways to authenticate with the MCP Registry besides GitHub. It enables custom domains for server name prefixes, while GitHub authentication requires a Model Context Protocol (MCP) server's name to start with `io.github.your-username/`. The Registry supports multiple authentication methods, and with each one it verifies that the publisher controls the namespace in the `name` property of `server.json`. The MCP Registry is currently in preview, so breaking changes or data resets may occur before general availability.